# Worked example: switching a PHP app, a Go worker, and the `ant` CLI to Claude API version 2026-10-21

A team runs a PHP web app and a Go background worker, both calling the Claude API through Anthropic's SDKs. Developers also have the `ant` command-line tool installed from Homebrew. The goal is to get all three onto releases that use API version `2026-10-21`.

**PHP app.** The target is `anthropic-ai/sdk` 1.0.0, the earliest PHP release on the new API version. A developer first runs `composer update`, and the package stays below 1.0.0, because that command works only within the version constraint the project already has. The command that performs the upgrade is:

```bash
composer require "anthropic-ai/sdk"
```

**Go worker.** The target is Go SDK 2.0.0, the first on `2026-10-21`. Its module path is `github.com/anthropics/anthropic-sdk-go/v2`, since each new major version of a Go module is imported under a new path. The worker imports both the root module and `github.com/anthropics/anthropic-sdk-go/option`, so the developer edits both to begin with the `/v2` path:

```text
github.com/anthropics/anthropic-sdk-go/v2
github.com/anthropics/anthropic-sdk-go/v2/option
```

After the imports are changed, one command fetches the module:

```bash
go get github.com/anthropics/anthropic-sdk-go/v2
```

**CLI.** For `ant`, the first version that uses `2026-10-21` is 2.0.0. The Homebrew command has not changed, so each developer upgrades with the one already in use. A teammate who installs from the release downloads also finds those the same as before.

**Result.** The app is on PHP SDK 1.0.0, the worker on Go SDK 2.0.0, and the CLI on 2.0.0. The team's remaining work is to update the code for the breaking changes and test it before release.